**Q: At startup I was going to download every `SKILL.md` from my connected MCP servers so I can index them. Good plan?**

No. In the non-normative host sketch of SEP-2640 (MCP Skills Extension, created 2026-04-23), the host builds one internal skill registry at startup and again whenever connections change. It draws on filesystem skill directories and on the `skills/list` results of every connected server that declares the `io.modelcontextprotocol/skills` extension. That step reads only the listing: the host MUST NOT fetch `SKILL.md`, or any supporting file, while assembling the registry. The download is also unnecessary, because each listing entry has a `frontmatter` field that carries everything the registry needs, including the skill's name and description.